**Moving through a long list of jobs by keyboard**

Marcus runs an agency and has twenty Claude Code jobs on screen by Friday. To find the one named for a client's checkout bug, he holds the down arrow and reads every row on the way to the finished ones at the bottom.

The screen is agent view, the research preview list opened with `claude agents`, which groups background sessions under headers such as Needs input, Working, and Completed. Claude Code v2.1.288 added two shortcuts for getting around it. `Ctrl+F` finds sessions by name, and `Alt+↑` / `Alt+↓` jump between group headers.

On v2.1.288 or later, Marcus presses `Ctrl+F` to look up the checkout job by name, or `Alt+↓` to skip to the next group. If those keys clash with his terminal setup, he can rebind both shortcuts, along with `Ctrl+R`.